**Code generation in the Claude Agent SDK**

The Claude Agent SDK excels at code generation, according to Anthropic's article of September 29, 2025. Anthropic describes code as "precise, composable, and infinitely reusable," which in its view makes code an ideal output for agents that need to perform complex operations reliably. Developers building agents are advised to consider which of their tasks would benefit from being expressed as code, since Anthropic says the answer often unlocks significant capabilities.